A recruiting tool pulls contact details from résumés. Not every résumé gives a phone number, so the developer left `phone` optional, and she wants to avoid losing a number when one is present.

With structured outputs, the Claude API feature that makes a response follow a JSON schema, good practice on any model is to mark every property as required and to allow `null` where the input might lack a value:

```json
{
  "type": "object",
  "properties": {
    "name": { "type": "string" },
    "phone": { "type": ["string", "null"] }
  },
  "required": ["name", "phone"],
  "additionalProperties": false
}
```

Now `phone` is always part of the object, holding either a string or `null`. One condition applies on Claude 5.5 and earlier models: properties that allow `null` count toward the limit on union types there, so she should watch how many nullable fields she adds on those models.